Multi-level organization is a key feature of `enterprise-devops`, the advanced Claude Code plugin example in the plugin-structure skill of Anthropic's plugin-dev plugin. Commands are grouped by function into CI, monitoring and admin (`commands/ci/`, `commands/monitoring/`, `commands/admin/`). Agents are separated by role into orchestration and specialized (`agents/orchestration/`, `agents/specialized/`). Skills carry rich resources in the form of references, examples and scripts, as `skills/kubernetes-ops/` does with its `references/`, `examples/` and `scripts/` folders.